`mail:write` and `mail:write:admin` are two of Zoom's classic OAuth scopes, the named permissions a Zoom app is granted. The classic-scopes reference of the Zoom plugin in anthropics/knowledge-work-plugins describes `mail:write` as "Read and write user’s own mailbox content." Its admin counterpart reaches further: `mail:write:admin` reads and writes the content of all mailboxes under the account, along with account-level settings.